Diego's travel-planning agent hands out jobs such as flights, hotels and museums through a home-made delegation tool. The tool blocks until the worker finishes, so the coordinator freezes and the jobs run one after another.

The Claude Cookbook's async subagents pattern (recipe "Async multi-agent orchestration", Anthropic Python SDK plus asyncio) gives the lead agent a custom tool, `create_subagents`, that returns immediately. The helpers it starts run concurrently in the background, in parallel with the lead.

```python
{
    "name": "create_subagents",
    "description": "Spawn helper subagents. Returns immediately — helpers run concurrently in the "
    "background in parallel with you. Each gets base_instruction, optionally + "
    "per_subagent_instructions[i].",
    "input_schema": {
        "type": "object",
        "properties": {
            "base_instruction": {"type": "string"},
            "per_subagent_instructions": {
                "type": "array",
                "items": {"type": "string"},
                "maxItems": 10,
            },
        },
        "required": ["base_instruction"],
    },
}
```

The `base_instruction` string is required and goes to every helper. The `per_subagent_instructions` array of strings is optional and capped at 10 items. For Diego, the trip dates belong in the base instruction and the three jobs belong in the array.